**How to lay out a custom Agent Skill for PDF work**

A custom Agent Skill is a folder that Claude works with from the filesystem of its virtual machine. A Skill named `pdf-processing` can be organized into four files:

- `pdf-processing/SKILL.md` holds the main instructions.
- `pdf-processing/FORMS.md` is a form-filling guide.
- `pdf-processing/REFERENCE.md` is a detailed API reference.
- `pdf-processing/scripts/fill_form.py` is a utility script.

Start with the body of `SKILL.md`, which is written in Markdown. It can mix headings, code examples and links to the other files in the folder. This body gives a Python quick start with the `pdfplumber` library and then hands form filling off to a separate guide:

````markdown
# PDF Processing

## Quick start

Use pdfplumber to extract text from PDFs:

```python
import pdfplumber

with pdfplumber.open("document.pdf") as pdf:
    text = pdf.pages[0].extract_text()
```

For advanced form filling, see [FORMS.md](FORMS.md).
````

Next, sort the remaining material by kind. Additional instructions go in extra Markdown files like `FORMS.md` and `REFERENCE.md`, which carry specialized guidance and workflows. Code goes in executable scripts like `fill_form.py` or `validate.py`. Resources are reference materials, for example database schemas, API documentation, templates or examples.

Finally, make sure that the instructions point to each bundled file. Claude accesses these files only when they are referenced. After reading `SKILL.md`, it follows a pointer like the `FORMS.md` link above by issuing another bash command to read that file.